# Reg BI and FINRA Rule 2210 Compared

Broker-dealer activity gets its own set of checks in the SEC compliance checklist that supports the compliance skill of Anthropic's Claude for Financial Advisors plugin. These checks reach broker-dealer-only firms and also dual registrants, meaning firms that are both a registered investment adviser (RIA) and a broker-dealer. The checklist is a July 2026 snapshot, to be verified against current SEC guidance when a review is high-stakes. It names two rules.

| | Reg BI | FINRA Rule 2210 |
|---|---|---|
| Subject | Recommendations to retail customers in a broker-dealer capacity | Retail communications |
| Core standard | Disclosure, Care, Conflict of Interest and Compliance obligations | Fair and balanced, with no exaggerated, unwarranted or misleading claims |
| Procedural item | Form CRS delivered | Principal approval and filing requirements for certain categories |

The two rules look at different things. Reg BI concerns a recommendation, so the review asks about the four obligations and whether Form CRS was delivered. Rule 2210 concerns the communication, so the review reads its claims for balance and asks whether it belongs to a category that needs principal approval or filing.

One recordkeeping concern in the checklist touches both kinds of firm. Business messages sent through personal email, personal text or WhatsApp and missed by the firm's archive are called off-channel communications. According to the checklist, they are a major focus of SEC enforcement, which has included a multi-billion-dollar sweep spanning broker-dealers and RIAs. Every business communication must therefore take place on an approved, archived channel.